**The advanced file analysis sandbox in Chat**

The advanced file analysis sandbox, where commands run for a Chat conversation in Claude Desktop on third-party (3P), has one writable location: the conversation's `outputs/` directory, inside the session directory. The limit on writing doesn't cut it off from the network. Commands in the sandbox can reach the hosts listed in the `allowedEgressHosts` setting.